A front-end lead at a museum's ticketing team keeps finding tokens typed straight into TypeScript files during review. He would like them flagged at the moment the edit is made in Claude Code.

The README of hookify, Anthropic's plugin for writing hooks as markdown rule files, includes an example for exactly this, named `api-key-in-typescript`:

```markdown
---
name: api-key-in-typescript
enabled: true
event: file
conditions:
  - field: file_path
    operator: regex_match
    pattern: \.tsx?$
  - field: new_text
    operator: regex_match
    pattern: (API_KEY|SECRET|TOKEN)\s*=\s*["']
---

🔐 **Hardcoded credential in TypeScript!**

Use environment variables instead of hardcoded values.
```

With `event: file`, the rule watches file edits. The first `regex_match` condition limits it to paths ending in `.ts` or `.tsx`. The second looks in the newly added text for `API_KEY`, `SECRET` or `TOKEN` followed by an equals sign and an opening quote. Both must match, and the message then advises environment variables in place of hardcoded values.